Consider an agent in Claude Managed Agents that reads release pages from two vendor sites, both known before the session begins. Under `limited` networking, the environment must carry those sites in `allowed_hosts`, and doing so opens them to the sandbox too, beyond the web tool itself. The sites are also recorded on the enabled web tool (`web_fetch` here, and the same applies to `web_search`), in its setting named `allowed_domains`.